Getting a finished payroll into the ledger can happen in two ways: a direct post through a connector that is able to write journal entries, or a balanced entry given to the owner or bookkeeper for manual keying. The first route depends on a capability that shifts from release to release. For that reason Claude should confirm it before making any promise, and should never present a single ledger as the place where the entry is expected to go. These rules come from the Books Sync reference of payroll-prep, a skill in Anthropic's small-business plugin in the anthropics/knowledge-work-plugins repository on GitHub.